One reworded sentence in an early system instruction is enough to change what Claude prompt caching looks up at a breakpoint many blocks later. The same is true of an edit to the marked block itself. The reason is that the value stored for a `cache_control` breakpoint in the Claude Messages API is derived from all content up to and including that block. This value is the prefix hash, and it is cumulative.